**Q: My team lives in Slack, and I heard you can tag Claude there to hand it work. I assume that comes with every Claude plan?**

The feature is real, but Anthropic lists it for specific plans. It is called Claude Tag, and Anthropic's Claude product overview says it is available on Team and Enterprise plans. Claude Tag lets you work with Claude directly in Slack. The overview's description of how you use it is short: "Tag Claude and it gets things done." It is one of several ways Claude works inside other apps, alongside Claude in Chrome for the browser and Claude for Microsoft 365 for Microsoft's apps.